A repair-shop assistant calls a tool that returns an appliance manual as several blocks. To cache the manual, the developer marks the first block inside `tool_result.content` with cache control, the prompt caching marker. The Claude API replies with a validation error.

The marker is in the wrong place. Since May 1, 2025, cache control must be specified directly in the parent `content` block of `tool_result` and `document.source`. Moving it to the parent block fixes the request.

One exception explains why an older tool of hers still works. For backward compatibility, when the API finds cache control on the last block in `tool_result.content` or `document.source.content`, it automatically applies it to the parent block. On any other block inside those two fields, cache control produces a validation error.